A QA analyst is building a checklist for a support agent that runs on Claude Managed Agents and uses tools from an MCP server. He needs one row for every named configuration in that toolset, showing whether it is switched on and which permission rule applies.

Those rows come from `tools.mcp_toolset.configs` in the `anthropic_beta_agent` data source, part of Anthropic's Terraform provider, which is in public beta. `configs` is an attributes list, and each item has three read-only attributes:

- `name` (String)
- `enabled` (Boolean)
- `permission_policy` (nested attributes), the permission policy for tool execution

He fills his first column from `name`, the second from `enabled` and the third from `permission_policy`. The toolset's `default_config`, the resolved default for all of the server's tools, sits beside this list and has `enabled` and `permission_policy` but no `name`.